A night-shift engineer at an elevator-maintenance firm filters the agent server's logs for news about its new storage and gets empty output. With no error showing, she is tempted to call the job done.

Empty output isn't a pass. A self-hosted Claude Managed Agents server tests its file store at startup, the store being the bucket or directory that the Files API (in preview) depends on. Filtering the logs for `file store` leads to one of three outcomes:

- `the file store works: the server wrote, read and deleted an object` means the store is ready.
- `the file store failed its check` means it isn't, and the `error` field on that same line gives the cause.
- Neither line means the logs need reading to check that the server started.

The engineer is in the third case, so she drops the filter and looks for whether the server came up at all.